**One project thread, two records, and I can't join them**

*In the new projects experience, a thread ran on someone's laptop. The Compliance API seems to return it as both a remote and a local session. Which field connects them?*

None does. A thread that runs on a user's machine can also be returned as a local session, and no field links it to the remote record.

On the remote side, a project's conversation and each of its threads run as one or more remote sessions. You can recognize them by these values:

* `product_surface` is `claude_projects`.
* `claude_project_id` holds the project's ID.
* `user` is the project's owner.
* `agent_id` is `null`.

These session endpoints are for Claude Enterprise organizations only.